**Q: If Claude Sonnet 5 reports every issue in a review, won't my engineers drown in an unsorted pile? Surely the model has to cut the list itself.**

It doesn't have to cut anything if it labels what it reports. The recommended code-review prompt for Claude Sonnet 5 closes with this line:

```text
For each finding, include your confidence level and an estimated severity so a downstream filter can rank them.
```

Every finding then arrives with two labels: how sure the model is, and how serious it estimates the issue to be. A downstream filter, meaning a step that runs after the model's finding stage, uses them to order the list. The model's doubts show up as a low confidence label on a reported finding instead of as a finding that was silently dropped.